Noor, a freelance brand designer on the Pro plan, built palettes and component sets for several clients in the old separate design tool. That tool, the standalone version of Claude Design, closed on December 14, 2026, and she fears she must rebuild each set by hand.

On paid plans, design systems made in the standalone version can be moved from the Artifacts page in Claude. Once moved, Claude can use them in any chat, including in Claude Code.

Two exceptions affect other people. With the HIPAA-ready configuration, design systems move only when an Owner or Primary Owner uses "Move everything." The Free plan doesn't include design systems in Claude, although Free users can download the ones they own. Noor is on a paid plan without that configuration, so she opens the Artifacts page and moves hers.